**With hosted OAuth mode Anthropic supplies the client identity, so can I skip `authorizationServer` and let Claude Desktop on 3P work it out?**

You can't. In a `managedMcpServers` entry with `oauth.mode` set to `hosted`, `oauth.authorizationServer` is required. It is a JSON array holding the exact issuer string, or strings, that the MCP server's authorization server advertises.

Exactness matters because Anthropic signs the identity only for the issuers in that array. Copy each issuer as it is advertised instead of retyping an approximation:

```json
"oauth": {
  "mode": "hosted",
  "authorizationServer": ["https://auth.example.com"]
}
```

Hosted mode also requires Claude.ai sign-in, and `clientId` stays unset.